# Facilitator's notes: a first workshop on Claude Managed Agents

These notes are for someone leading a group through onboarding to Claude Managed Agents, the hosted agent product in which Anthropic runs the agent loop and the sandbox.

**Write the arc on the board.** Onboarding has four beats, always in this order: describe, agent, environment, session. Participants who have used the Console quickstart will recognize it, because the quickstart follows the same arc.

**Let people start without tokens.** Both the Console quickstart and the `/claude-api managed-agents-onboard` command follow a philosophy called "value before credentials". A participant goes from an idea to a runnable session before the flow asks for any authentication, so the opening minutes go to ideas and not to hunting for third-party tokens.

**Have everyone draft a description.** It should answer two questions: what the agent should do, and what kicks it off. The trigger is a person, an event or a schedule. "Summarize new support tickets every weekday morning" answers both. Nothing is configured until the description has been given in full, and the agent config (the reusable definition of the agent) is then drafted from it.

**Run the bare command.**

```
/claude-api managed-agents-onboard
```

With no argument it starts an interview, which announces three moves: the agent, the environment it runs in, and a live test session. Someone may ask why the board shows four items. The extra one is the description that opens the flow.

**Keep a fallback for people with no idea yet.** A ready-made quickstart template is selected by adding its name:

```
/claude-api managed-agents-onboard deep-researcher
```

A valid name is the file stem (the file name without its extension) of one of the quickstart templates in the `claude-api` skill.